Which proficiencies and skills make up Netflix's maturity model for Claude Code, what infrastructure measures them, and what Netflix learned along the way were the topics promised for one Code with Claude session. Its description said that Eric Wendelin would walk the audience through them. The talk carried the title "The AI-native engineer: How Netflix moves engineers up the Claude Code maturity ladder."